Kenji is writing an inventory script for a university department. For every add-on in the organization he wants a column showing who it reaches, and he's unsure whether one call works for all of them.

In the organization Plugins API, the right endpoint depends on who owns the Plugin. For an organization-owned Plugin, installation settings say which members it is for, and three endpoints list, set and remove them:

```
GET    /v1/organizations/plugins/{plugin_id}/installation_settings
POST   /v1/organizations/plugins/{plugin_id}/installation_settings/{target}
DELETE /v1/organizations/plugins/{plugin_id}/installation_settings/{target}
```

For a member-owned Plugin, the relevant record is the shares its owner has given:

```
GET /v1/organizations/plugins/{plugin_id}/shares
```

Kenji's script therefore branches on ownership, whose type is `"organization"` or `"user"`. It reads installation settings for the first kind and shares for the second.